**Version references in `subagents.predefined_agents`**

Entries in `subagents.predefined_agents` resolve to specific agent versions when the lead agent is created or updated in Claude Managed Agents (beta), and the lead's configuration is snapshotted with them. Later edits to a subagent's definition are not picked up. Delegating to the newer version requires updating the lead so that the list references it, for instance with an explicit pin:

```json
{ "type": "agent", "id": "agent_01Lm4cV8yQ2tNs7XbKdR5h", "version": 2 }
```

The list is part of the `multiagent_20261001` type, which isn't available on Amazon Bedrock.